**Test setup reports that it couldn't run**

**Test setup**, the Claude Console check for a customer-owned bucket in Enterprise Frontier Safeguards (EFS, beta), can say that Anthropic couldn't run the test. The response to this message is to let a few minutes pass and run the test again. If the same message comes back each time, report it to your Anthropic account team.